Around May 11, 2026, the shares of work categories moved in a way that fit a change in Anthropic's labeling pipeline better than a change in what users were doing. For that reason the analysis was limited to the three complete weeks from May 11 to 31 rather than a longer period. Since all reported shares postdate the change, Anthropic stated they hold whichever explanation is right. This window choice belongs to Anthropic's Claude Cowork usage study.